Continuing a declined Claude API response on a different model is possible when the refusal hands back a token for resuming. Such a token, which a refusal can return, stands in for the fallback credit token. The same refusal will have no trace of the interrupted block in `content`. These two behaviors depend on one condition: Resumable Messages must be turned on.